**`content` on a `Message` response**

`content` is the field of a Claude Messages API `Message` object that holds what the model generated. It is an array of content blocks, and each block has a `type` that determines its shape. A simple text reply looks like this:

```json
[{"type": "text", "text": "Hi, I'm Claude."}]
```

The block types include `text`, `thinking`, `redacted_thinking`, `tool_use`, `server_tool_use`, `web_search_tool_result` and `web_fetch_tool_result`. Because each of these has different fields, code should read `type` before it reads anything else in a block.